A Zoom integration might need a configurable mix of surfaces, embeds, OAuth and webhooks. It might instead need backend automation that no user authorizes, or nothing more than incoming events without API access. These three needs correspond, in order, to General App, Server-to-Server OAuth and Webhook Only. The App Types reference of the partner-built Zoom plugin for Claude, found in Anthropic's knowledge-work-plugins repository, lists them as the 3 app types of Zoom Marketplace.